**Q: I've been reviewing vendor paper for years and I'm tired of "consider revising." What does a single finding from the commercial-legal plugin contain?**

Step 3 of the plugin's `vendor-agreement-review` skill has Claude compare each category in the team playbook with the matching contract section. Each deviation gets its own block with these fields:

- **Playbook says:** the team's standard position, quoted.
- **Contract says:** the exact quote from the contract.
- **Gap:** the type of deviation.
- **Legal risk** and **Business friction:** two ratings.
- **Why it matters:** one or two plain-English sentences on what goes wrong for the business.
- **Proposed redline:** replacement language ready to paste into a markup.
- **If they won't move:** the playbook fallback, or "escalate to [person]" if no fallback exists.